A release engineer named Tomás has Claude Code hand a long test run to a helper agent, and he asks to be notified when the run finishes so that he can step away from his desk. He returns to find that no alert arrived. The helper reported this instead: `Not sent — there was no way to deliver this notification`.

The helper is a subagent, an agent that Claude starts to handle part of a task outside the main conversation. The message says that the notification wasn't sent because there was no way to deliver it. When a Claude Code subagent reports this, the fix is to ask Claude to send the notification from the main conversation. Tomás types, "Send that notification from this conversation instead of from the subagent."